**`client.beta.memory_stores.list()` and its default filter**

`client.beta.memory_stores.list()` is the Python SDK method that lists the Claude Managed Agents memory stores (beta) in a workspace. Called without options, it skips archived stores, which are stores that were made permanently read-only. Setting `include_archived` to `true` brings them into the results. The option is written `includeArchived` in Java and PHP and `IncludeArchived` in C# and Go.

```python
for memory_store in client.beta.memory_stores.list(include_archived=True):
    print(memory_store.id, memory_store.name, memory_store.archived_at)
```

Each result exposes `id`, `name` and `archived_at`.